A cast plus a `TODO(port)` marker is what the TypeScript translation of toml 0.10.2 needs at one spot in the encoder, because raw list elements get passed into a recursive call there. The call in question is to `dump_sections`, at `encoder.py:203`. Skeptic round 1, the audit of inventory rows preserved in Anthropic's code-migration-kit-with-claude-code repository under `examples/run1-toml/audit-notes.md`, reported the finding.